A shoe manufacturer retired the "Trail 2" collection label, and its developer worries about a weekly job that rewrites every Claude project's labels from a master file. Six projects still carry that label, and a seventh has just been added to the file with it.

The labels are project tags, managed through the Claude Admin API (beta, header `ce-project-tags-2026-10-09`). For the six projects nothing breaks. Sending a value that a project already has changes nothing and always succeeds, even if the value or its tag key is archived. The seventh is different, because an archived value can't be set on a project that doesn't already have it, so that row needs an active value.

If the whole "collection" tag key were archived, the six resends would still succeed, but the job couldn't give any project a new value for the key or add values to its list.